After lunch, Yuki's local test scripts for a crossword-hint app were running under her admin identity, though she had edited nothing. That morning she had signed in to Anthropic's `ant` CLI with `--profile` to add a telemetry destination, the endpoint where the Claude API sends OpenTelemetry spans.

Signing in with `--profile` makes that profile the active profile. From then on, Anthropic SDK clients and `ant` commands that don't name a profile use it. The exception is an environment where `ANTHROPIC_API_KEY` is set. Yuki's shell had no such variable and her scripts named no profile, so they picked up the new one.

To switch back, she runs `ant profile activate` with the profile that was active before. She doesn't have to remember it, because the sign-in prints that earlier profile's name.